A bike-rental kiosk opens each session with a canned greeting, "Hi, where are you riding today?", shown before the customer types anything. The developer mirrors the on-screen transcript into the request, so the greeting becomes the opening entry of the history sent to Claude.

That ordering breaks a rule of the Claude Messages API: the first message in the `messages` array must have the role `user`. A history that begins with an `assistant` entry does not satisfy it. The kiosk can keep displaying its greeting and start the array at the customer's first words. In the TypeScript SDK:

```typescript
const messages: Anthropic.MessageParam[] = [
  { role: "user", content: "I want a bike for the river trail." },
];

const response = await client.messages.create({
  model: "claude-opus-5-6",
  max_tokens: 16000,
  messages,
});
```

Replies from Claude are then added after that entry with the role `assistant`.